Marcus ships a desktop client that connects to many Model Context Protocol (MCP) servers, some of them slow to upgrade. An optional feature he uses has just joined the main protocol, and he is hunting for the calendar date when he can delete the old announcement code.

No such date exists. SEP-3392, the MCP Extension Lifecycle created 2026-09-25, covers an extension promoted to Core in a released protocol revision R. A request that declares an earlier revision uses the extension as defined by its final revision. Because Marcus's client still supports earlier revisions, it SHOULD keep advertising the extension identifier, so that a server that does not yet support R can fall back to the extension behavior.

A peer stops advertising the extension when it no longer supports any revision earlier than R. There is no separate sunset period.